# Incident review: the afternoon the webhook key was unavailable

This sample review covers organization webhooks, a Claude API beta (header `webhooks-2026-10-07`) in which Anthropic sends events about an organization to registered URLs. The team's default workspace, where Anthropic stores these endpoints, uses a customer-managed encryption key held in the team's key management service (KMS).

**What happened.** For a few hours Anthropic could not use the key. One endpoint had been renamed after the key took effect, so its `name` and `description` were encrypted with that key. A single encrypted value is enough to make an endpoint depend on the key.

**What we observed.**

- The renamed endpoint received nothing, for any event type.
- Getting that endpoint failed, and an attempt to delete it failed too.
- `GET /v1/organizations/webhooks` failed outright, because one dependent endpoint blocks the whole list.
- Creating a replacement endpoint failed. Create, update, and replace-secret requests usually fail for all endpoints during such an outage, including endpoints that don't depend on the key.

Failed requests in this situation usually return a `500`.

**Why diagnosis was slow.** We searched saved endpoint responses for a sign of which key protected each value. No endpoint field tells Anthropic's key apart from the customer-managed one, so we reconstructed the answer from our change history.

**Recovery.** The endpoint had stayed enabled, and deliveries resumed once Anthropic could use the key again. Events from the outage were dropped and never arrived, so we caught up by listing our keys and validating each one.

**Action items.**

1. Record every create, update, and secret replacement.
2. Run the catch-up check after any key outage.
3. Treat deleting the key in the KMS as irreversible: all of the failures above would become permanent, and no new endpoint could be created.